**`claude plugin validate`**

`claude plugin validate` is a Claude Code command that checks a Claude plugin folder, and it requires Claude Code to be installed. Run it from the folder's parent, passing the path to the plugin:

```bash
claude plugin validate ./expense-reports
```

When the manifest and any component files parse, it prints `✔ Validation passed`. When they don't, it names the field to fix.